**Q: My assumption is that the stub plugin for Claude only covers a small slice of what the stub accounting app can do. Is that how it's pitched?**

No, the listing claims the opposite. In the Claude marketplace, stub's listing says: "Do any accounting operation via MCP, if it's possible in the application it's possible by AI." MCP stands for Model Context Protocol, the route through which the plugin offers those operations. The claim is one of parity: whatever operation can be done in the stub application is also said to be possible by AI. This is a statement made in stub's listing. The tools named there include ones that add, create and delete records, such as `add_document_line`, `create_account` and `delete_expense`.